**Decision record: an allowlist for the product Q&A agent**

*Question.* Our Claude Managed Agents agent (beta header `managed-agents-2026-04-01`) answers product questions with `web_search` and `web_fetch`. Each tool's config entry can hold a domain list, and we had to choose which kind.

*Options.* With `allowed_domains`, the listed hosts are the only ones the tool can reach. With `blocked_domains`, the listed hosts are off limits. One entry cannot mix the two: the API answers with a 400 `invalid_request_error` that includes `Only one of allowed_domains or blocked_domains may be set.`

*Decision.* Both tools get `allowed_domains`, because the useful sites are few and known.

*Consequences we accept.*

1. An allowlist faces a provider check. The API rejects a domain in `allowed_domains` that Anthropic's crawler is not allowed to access. That check, along with the format and limit checks, runs when an agent is created or updated, and when a session that supplies `tools` is created or updated.
2. Our cloud environment uses `limited` networking, whose `allowed_hosts` list also applies to the web tools. Session create and session update therefore compare `allowed_domains` with `allowed_hosts`, and they fail with a 400 error when an enabled web tool lists an entry that is not within `allowed_hosts`. Adding a site means reviewing both lists.
3. Refusals look different for each tool. A fetch outside the list returns an error result to the agent, which we can count by watching for `agent.tool_result` events with `is_error: true` and `url_not_allowed` in the content. Search omits results that the list does not allow, so a thin set of results may mean that a site is missing from our list.